**Sentence splitting doesn't suit my transcripts. Can I control what Claude cites?**

*I pass meeting transcripts and bulleted notes as plain text with citations on. I'd like the citable unit to be a speaker turn or a bullet. Is there a way to do that?*

Switch the document type. The Claude API's citations feature automatically chunks plain text and PDF documents into sentences. For more control over granularity, send a custom content document, which is a document built from a list of content blocks you define. The API uses those blocks as they are, without further chunking. Put each speaker turn or bullet point in its own block, and citations come back as a 0-indexed range of content blocks in the list you provided.